**Token counting: `compaction` ignored, with one exception**

The token counting endpoint of the Claude API takes no action on the parameter that requests on-demand compaction (beta):

```json
{
  "compaction": {"type": "summarize"}
}
```

The endpoint ignores it. One case is different. Async tools can produce a `tool_result` block with `status: "running"`, and when `messages` contain such a block while `compaction` is set, the token counting request returns a 400 error, just as a compaction request would.